**Choosing binaries for Ruby gems and Python wheels in a Claude Code cloud session**

Ruby gems with native extensions and prebuilt Python wheels can ship as precompiled binaries, and the binary should fit the machine where the session executes, not your own computer. For a Claude Code cloud session in an Anthropic-hosted environment, that machine is an Ubuntu 24.04 virtual machine with an x86_64 architecture. Pick the dependency's x86_64 Linux build.